**How to prepare a Claude apps gateway for log collection and a sign-in notice**

These steps are for the operator of a Claude apps gateway, which Claude Code developers sign in to and which has upstreams such as Amazon Bedrock. Every option and warning below arrived with Claude Code 2.1.319 (November 6, 2026).

1. **Switch the log format if your collector reads the level from a field.** Set this for the gateway:

```
CLAUDE_GATEWAY_LOG_FORMAT=json
```

Operational log lines then become JSON with `severity`, `time` and `message`.

2. **Add a sign-in message if you want one.** The optional `login_notice` setting holds text that you define. It appears on the gateway's browser verification page and on Claude Code's sign-in screen.

3. **Start the gateway and look for a guardrail warning.** When managed settings name an Amazon Bedrock guardrail in a header, the gateway does not forward it. The release added a start-up log warning for that situation, raised when no `bedrock` upstream sets a `guardrail`.

4. **Read the remaining start-up warnings.** The release added warnings for four more conditions:
   - The upstreams mix AWS GovCloud with other upstreams.
   - The gateway's environment contains base URL variables.
   - One policy lists a custom model id by name while another policy's `availableModels` also allows it (the boot warning covers one such case).
   - A policy has no `desktopHome` and relies on `coworkTabEnabled: false` or `chatSessionRetentionDays`. This warning was added ahead of Claude Desktop's November 10 change.